A team's day-to-day privacy practice can move ahead of what its written policy says. Detecting that drift in Anthropic's privacy-legal plugin requires the folder or shared drive holding finished privacy impact assessments (PIAs), data processing agreement (DPA) reviews and triage results, which gets crawled. Proposing fixes requires a second location, the real privacy policy document, which Claude reads in order to suggest edits. The skill that performs the crawl, in the claude-for-legal repository, is `/policy-monitor`.